**Design note: chained skills in Claude's Small Business plugin**

The Small Business plugin for Claude (Pro, Max, Ultra, Team or Enterprise plan) is made of skills, each a set of instructions for one task. Some of them are chains: they run a few of the other skills in sequence and ask for the user's decision between steps, which keeps a bigger job to one ask. Four chains show the pattern.

| Chain | Runs | Result |
|---|---|---|
| `/pay-the-bills` | `ap-processor`, `cash-flow-snapshot`, `month-end-prep` | Bills coded, cash checked, payment run lined up for the user's OK |
| `/restock` | `inventory-planner`, `ap-processor` | Reorders worked out, purchase orders and supplier emails drafted and logged in the books |
| `/close-month` | `month-end-prep`, `cash-flow-snapshot`, `report-builder` | Books closed, cash forecast updated, close packet written for the accountant |
| `/tax-prep` | `month-end-prep`, `tax-season-organizer` | Books confirmed closed, then quarterly taxes or a 1099 list prepared for the accountant |

The building blocks are shared. `ap-processor` serves both bill payment and restocking, and it is also a skill in its own right: it takes bills from the inbox or from uploads, assigns each to the right account, and lines up who to pay, working with Expensify, Gmail, Intuit QuickBooks, NetSuite, Notion, Ramp, Xero or Zoho Books.

The pauses between steps fit the way the plugin is meant to be run, as delegation in two moves. The user states the job in plain words so Claude selects the right skill, then stays involved and reads whatever Claude stages before it goes out. Capability comes from Claude, and the intent and judgment calls belong to the user.